A contractor inherits a support widget for a car rental firm. It asks for the conversation's status on a timer, and when the same notification arrives twice, it writes two wrap-up records. He wants to know how it should have been built.

The event-driven contract in the partner-built Zoom plugin for Claude, part of Anthropic's knowledge-work-plugins repository, sets three rules for Zoom Contact Center integrations. Polling, which means repeatedly asking for the current state, should not be the primary strategy. The integration should subscribe early and keep handlers idempotent, so that running a handler again on the same event has no further effect. It should also handle out-of-order or repeated events safely.

He replaces the timer with callbacks registered before the UI launches, as the plugin's lifecycle orders. Then he rewrites the handler so a repeated `end` status for one `engagementId` produces one record.